A reviewer at a marketing-copy platform has read a batch of flagged transcripts and concluded that a user really did misuse Claude. The developer supporting him has only written "all clear" responses so far and needs to know how to record the opposite result.

The transcripts came in a Safety Case, the file that Enterprise Frontier Safeguards (EFS) on Amazon Bedrock places under `review-cases/` when automated review finds possible misuse. The answer goes in `review-responses/CASE_ID.json`, named with the Case's ID, and two fields carry the finding.

The `determination` field takes the value `violation` in place of `no_violation`. The `policy_categories` field holds categories copied from the Case's own `policy_categories`, limited to those the investigation confirmed, with a maximum of four. When none of the Case's categories matches what the reviewer found, the category to use is `other`. The developer caps the selection control at four entries.